Before planning a sprint, the engineering manager of a warehouse-scheduling app wants to know whether his company is even eligible to have encrypted copies of its Claude prompts and responses stored in its own Google Cloud buckets. He would rather find any blocker now than after the buckets are built.

The feature is Enterprise Frontier Safeguards (EFS), in beta on Google Cloud's Agent Platform, and one eligibility check concerns existing contracts. If a company has a Business Associate Agreement (BAA) with Anthropic, EFS is not currently available for its organization on this platform. The condition turns on the company's agreement with Anthropic and applies to the organization.

So the manager's first step is to find out whether his company holds a BAA with Anthropic. If it does, EFS on Agent Platform is off the table for now. If it doesn't, this particular restriction does not apply.